`multiple` is the kind attached to `system_and_tools_changed`, a preserved-thinking break on the Claude API in which the system prompt and the tools are both re-derived while the messages stay untouched. Replayed `thinking` blocks then fail the prefix check, which expects what preceded them to be unchanged. Startup, resume and reconnect code paths are the usual source, and a connector landing on request 2 is a typical case. The fix is to replay the stored prompt and tool text across restarts and across model switches.